An auction house uses a cataloguing agent that writes lot descriptions overnight, and the job takes about five hours. The agent calls Claude with the house's own credential, an OAuth access token issued through Linked billing (part of Claude Platform OAuth, a beta) that can bill only that customer. The developer wants to know whether one token will survive the night.

It won't: the access token is good for 1 hour at most. The vendor's back end has to renew it ahead of expiry by sending the auction house's refresh token to the token endpoint at `auth.claude.com`. Two things come back, a fresh access token and a fresh refresh token. The returned refresh token supersedes the one just sent, so it must be stored. The old access token stops working within a few minutes, so the running agent should switch to the new one promptly.